Three blocked operations on a new self-hosted Claude Managed Agents installation share one cause. Creating an `environment_variable` credential, starting a session with a `github_repository` resource, and saving an agent that names an MCP server are all impossible until the matching server setting is in place. Environment variable credentials, Git repositories, and MCP servers are off after installation, as are web tools and the Files API. Whichever of them an application needs should be set up ahead of creating its agents.